**PeakVI: poor clustering**

PeakVI is one of the scvi-tools models with its own entry in the troubleshooting guide of Anthropic's Bio-Research plugin (anthropics/knowledge-work-plugins). For poor clustering, the guide suggests two changes to the data: use more variable peaks, selected with scikit-learn's `VarianceThreshold` at a threshold of 0.05, and binarize the matrix so that every positive value becomes 1.

```python
from sklearn.feature_selection import VarianceThreshold
selector = VarianceThreshold(threshold=0.05)
adata = adata[:, selector.fit(adata.X).get_support()].copy()

adata.X = (adata.X > 0).astype(np.float32)
```